Someone who wants Claude's help drafting in Google Docs, analyzing in Google Sheets or building in Google Slides can get it inside the file they already have open. The same person may instead choose to work on those files directly in Claude. The add-on that brings Claude into these three apps is called Claude for Google Workspace, and Anthropic labels it a beta.